Anyone looking for AMD's verified Agent Skills gathered in one place can find them in the Claude marketplace, where they are offered as one bundled plugin. That plugin is named AMD Skills, and its listing sits at the address claude.com/marketplace/plugins/amd-skills. The listing's description begins with the words "AMD's verified Agent Skills in one plugin".